**If I set an `/autocompact` size in a Claude Code cloud session, I believe it now sticks for later sessions. True?**

Mostly true. As of Claude Code 2.1.345, Claude Code on the web saves the size you set with `/autocompact` for most of your later cloud sessions, provided they use the same model. In a terminal or VS Code, this needs v2.1.340 or later.

The same version requirement applies to another addition in 2.1.345. Remote Control's model menu at claude.ai/code gained the Fast mode switch, which requires Claude Code v2.1.340 or later and is shown only in sessions where fast mode is available.